An engineering manager keeps hearing his team argue over whose change made their assistant hard to work with. He wants an example showing that the trouble may have no single culprit. The StockPilot workshop from Anthropic's Code with Claude 2026 opens with a made-up case of this kind. Participants inherit an inventory-management agent for an outdoor-gear retailer. Over six months of production use it grew to 12 tools, 3 hardcoded subagents (separate agents that it delegates work to) and a system prompt of 402 lines. The workshop's diagnosis reads: "Every piece was a reasonable decision when it was added. The aggregate is the problem." The exercise is therefore to decompose the whole agent. The manager can show his team the overgrown original in `agents/before/`, inside the `agent-decomposition/` folder of the anthropics/cwc-workshops repository.